**Q: An app has a "Sign in with Claude" button, so Anthropic runs it or looks after it, right? I landed on an approval page for one I don't recognize.**

Anthropic doesn't manage the apps that offer Sign in with Claude, a beta feature. Whatever you share with one falls under that app's own terms and privacy policy, so read the app's name and web address on the approval page before you agree to anything.

For an app you don't recognize or trust, click "Decline." If you approved it earlier and it shows up under **External apps you signed in to with Claude** (Settings > Account in Claude), unlink it there.